**How the Agent Proxy runs the request hook**

The request hook (`request`) of Claude Code's self-hosted Agent Proxy runs as the proxy's account, with no arguments, no shell, and `/` as the working directory. It receives the request on standard input in HTTP/1.1 form. Its environment holds three variables:

```
PATH=/usr/local/bin:/usr/bin:/bin
CLAUDE_AGENT_PROXY_REQUEST_ID
CLAUDE_AGENT_PROXY_BODY_TRUNCATED
```

`CLAUDE_AGENT_PROXY_BODY_TRUNCATED` is set to `1` or `0`. The session's credential is not passed to the hook.